**Which response headers does Claude Code care about when it sits behind a gateway? And can I rewrite upstream errors into our own format?**

Four headers matter: `content-type`, `retry-after`, `x-should-retry`, and the `anthropic-ratelimit-unified-*` family. Claude Code reads them to notice stalled streams, to decide whether and when to retry a request, and to display usage limits.

As for errors, leave them alone. Your gateway should hand back error response bodies exactly as the upstream produced them. Claude Code has a capability-rejection recovery mechanism that matches on the upstream's error wording, so it needs the original text. Reformatting errors into a house style risks hiding the wording it looks for.